**`immediate: true` when registering a command (Claude Code mods)**

`immediate: true` is a field that a Claude Code mod adds when it registers a command with `$.command.register`. It lets the command open the mod's pane while Claude is still working. Without the field, a command that the user types during a turn waits until the turn ends, so the pane doesn't open until then.

```javascript
on('session.start', async ($, e, next) => {
  await $.command.register({ name: 'hello-tabs', description: 'Open the tabs pane', immediate: true })
  return next(e)
})
```